**"Connecting to devbox timed out" in Claude Desktop. Can I give SSH more time, and how much?**

Yes. When a Claude Desktop SSH connection times out, for example with `Connecting to <host> timed out`, increase `ConnectTimeout` in `~/.ssh/config` on your computer. The value depends on the connection:

* **Through a jump host or a `ProxyCommand`:** more than 90 seconds, plus any time that the jump host waits for you, such as for an approval on your phone.
* **A remote machine that takes more than 30 seconds to respond:** more than its response time, because Desktop's default `ssh` timeout is 30 seconds.

One limit remains: if the remote machine itself waits at login for a phone approval, you get at most 75 seconds to approve.